**Project and workspace carried in the request path**

One cloud route to Claude's Messages API (beta Create a Message) identifies both the Google Cloud project and the workspace through the URL path. The project comes from `$ANTHROPIC_GOOGLE_CLOUD_PROJECT` and the workspace ID from `$ANTHROPIC_GOOGLE_CLOUD_WORKSPACE_ID`, with `locations/global` between them. This route is Google Cloud (Anthropic managed), and its curl command begins like this:

```bash
curl https://claude.googleapis.com/v1/projects/$ANTHROPIC_GOOGLE_CLOUD_PROJECT/locations/global/workspaces/$ANTHROPIC_GOOGLE_CLOUD_WORKSPACE_ID/invoke/v1/messages \
```